A Compliance Access Key is the credential that an integration uses to pull Security posture activities from the Activity Feed of Anthropic's Compliance API. For this job the key must cover the organization whose activities you want, and it must carry either the `read:compliance_activities` scope or the `read:org_audit` scope. With such a key, a scheduled job reads the feed and delivers the activities as events to a security information and event management (SIEM) system.